An admin who wants to see how often each Skill is sent to Claude will not currently find usage analytics in the Skills API. The team's own application has to log the Skills included in requests. Those logs, together with user feedback and periodic evaluation reruns that reveal drift or regressions when workflows and models change, form the monitor step for Agent Skills.